`meeting_uuid` is the ID that goes into a Zoom RTMS signature for both meetings and webinars. The Zoom Plugin's RTMS connection reference stresses that webinars still use `meeting_uuid` and not `webinar_uuid`. Video SDK is the exception and uses `session_id`. A single expression pulls the correct value out of any product's webhook payload:

```javascript
const idValue = payload.meeting_uuid || payload.session_id;
```